**Five mistaken beliefs about advisor output**

The Claude API's advisor tool (`advisor_20260301`, beta) pairs an executor model with a stronger advisor model that supplies guidance mid-task. These corrections concern Messages API requests.

*"My request's `max_tokens` already limits the advisor."* It does not. The top-level field leaves advisor output unbounded, and that output is the biggest contributor to what the advisor costs. The limit that applies is a separate `max_tokens` on the advisor tool definition.

*"A cap just chops the advice at the limit."* Truncation is only part of the mechanism. The server also hands the advisor its remaining-token budget, which lets the advisor shape its answer to fit.

*"Encrypted advice hides truncation from me."* When the advisor reaches its cap, the content of the `advisor_tool_result` block carries `stop_reason: "max_tokens"` on `advisor_redacted_result` just as it does on the plaintext `advisor_result`, for any advisor model. You can use it to choose between raising the cap and letting the executor proceed with partial guidance. The signal appears only if the tool definition sets `max_tokens`.

*"An uncapped consult always runs to several thousand tokens."* The range of roughly 4,200 to 5,900 tokens came from Anthropic's hard reasoning benchmark, and such tasks draw substantially longer advice. Lighter workloads typically produce 1,400 to 1,800 tokens. Treat the benchmark as a guide to the ratio a cap can save, not as the baseline for every workload.

*"Caching should always be on."* Turn on the tool's `caching` option only when a conversation is expected to include at least three advisor calls.